**Where and how can members use Claude Code?**

The Claude Compliance API's Get effective organization settings endpoint shows which parts of Claude Code are open to an organization. Use inside the Claude desktop app, which admins see as "Desktop", is `claude_code_desktop_enabled`. Use in cloud sessions, labeled "Cloud sessions", goes by `claude_code_web_enabled`. Access to fast mode ("Fast mode") is `claude_code_fast_mode_enabled`, and running dynamic workflows ("Dynamic workflows") is `claude_code_workflows_enabled`. Claude Security, switched on with "Turn on for your organization", is reported as `claude_code_security_enabled`. Every one of these is a boolean, and the labels can differ between organizations.